One endpoint of a résumé-coaching app throws an exception immediately, and the network logs show that no request left the server. The other endpoints work. The failing one lists backup models in the request body, while the shared TypeScript client was recently given `betaRefusalFallbackMiddleware()`.

That function is Claude's client-side refusal fallback middleware, a beta feature that retries a request ending in `stop_reason: "refusal"` on models from its own fallback list. It can't be combined with the `fallbacks` request parameter. In every SDK that has the middleware, a request that sets `fallbacks` raises an SDK error before anything is sent, which is why the logs are empty.

The fix is to delete `fallbacks` from that endpoint's request and put those models in the middleware's fallback list. The list's items have the same shape as `fallbacks` entries, and they are tried in order.